**Delete app is offered, not required**

**Delete app** appears in the Claude Console, next to a message that the service account no longer exists, once the operator service account of a Linked billing app (beta) has been archived. That account is the one that bills linked customers. The app can be kept: `auth.claude.com` refuses its code exchanges only until a new operator service account is selected. One exception blocks that selection. When the app's default workspace has been archived as well, the Console can't select a new service account, and Anthropic support has to be contacted.